A team that upgrades an agent to a model released after its self-hosted Claude Managed Agents server's version will find one event type switched off at first. It makes no difference whether model calls go to the Claude API, Amazon Bedrock, Claude Models on Google Cloud (Google managed), Microsoft Foundry or the team's own model gateway. The events in question are `system.message` events, and the model entry setting to review before enabling them is `system_message_supported`.